Between 90 and 95 percent of support tickets reaching the right team or person at the first attempt is a common industry aim, and one that a team routing tickets with Claude can adopt. How complex the support structure is can shift the appropriate figure. The percentage comes from dividing correctly routed tickets by all tickets, and the resulting success criterion is called routing accuracy.